For an enterprise organization that builds reliable software, it is especially important that a partner be straightforward to work with and hold the same values of privacy and transparency. That view came from Taylor McCaslin, Group Manager of Product, Data Science AI/ML at GitLab, the DevSecOps company that uses Claude. The partner McCaslin said met that description, in the customer story on GitLab, was Anthropic.